Museum visitors talk to an audio-guide chatbot for a whole afternoon, and the developer's fix so far is deleting the oldest turns, so the guide forgets which galleries people already saw. The app reaches Claude through Claude Models on Google Cloud (Google managed).

Threshold compaction fits: the API replaces older context with a summary once input tokens reach a set trigger. On this platform it is a beta feature of the Messages API, and it works with these models:

- Claude Fable 5.2, 5.1 and 5
- Claude Mythos 5.2, 5.1 and 5
- Claude Opus 5.6, 5.5, 5, 4.8, 4.7 and 4.6
- Claude Sonnet 5.6, 5.5, 5 and 4.6
- Claude Haiku 5.5

The developer picks one of them, sends the beta header `compact-2026-01-12`, and adds a `compact_20260112` edit to `context_management.edits`.